**Q: We run a market-neutral strategy, and I'd like to know where our returns and our risk are really coming from. Would the Omega Point connector for Claude break that down, or is it built for simpler portfolios?**

Market-neutral portfolios are covered. The Omega Point connector for Claude offers performance and risk attribution, which decomposes both return and risk along five dimensions: factor, sector, theme, macro and crowding. Omega Point lists three portfolio styles for this capability: long-only, long/short and market-neutral. A manager of any of these can ask Claude in plain language to split return by sector, for example, or to split risk by factor, using the analytics behind Omega Point's institutional dashboards.